**Design note: three separate controls on the Microsoft 365 connector for Claude**

An administrator can decide who authenticates through the connector, which resource types it reaches, and whether Claude may write. Each decision is made in a different place.

**Who can authenticate.** In the Microsoft Entra admin center at entra.microsoft.com, open the M365 MCP Server for Claude enterprise application. Under Properties, set "Assignment required?" to "Yes," then add the permitted people under Users and groups. The connector has a second component, M365 MCP Client for Claude, which gets the same treatment. The two must be restricted to one identical set of authorized people.

**What can be reached.** Resource access follows the Microsoft Graph permissions authorized for the integration, and a Microsoft Entra admin can revoke them selectively. The path is Enterprise Applications, with the application type filter removed, then "M365 MCP Server for Claude," Permissions, and the Admin consent tab. Select a permission in the Microsoft Graph list, click "…", choose "Revoke permission," and confirm with "Yes, revoke." One revocation doesn't always end the access, because permissions can overlap. Files stored in SharePoint, for example, are also covered by Files.Read.All.

**Whether Claude can write.** Write tools are optional. Acting for a member, they send email, manage drafts and calendar events, change mailbox settings, create and update OneDrive and SharePoint files, and send Microsoft Teams messages. Leaving them disabled costs nothing in search, since read and search tools work identically in both states.